The memory-management skill is a file, `productivity/skills/memory-management/SKILL.md`, that belongs to the productivity plugin in Anthropic's GitHub repository anthropics/knowledge-work-plugins. Its own description calls it a "Two-tier memory system that makes Claude a true workplace collaborator." The skill exists to decode workplace shorthand, acronyms, nicknames and internal language, with the aim that Claude understands a request the way a colleague would.